# How to fit a large variant matrix into a commerce-agents backend

In Anthropic's commerce-agents repository, a *family* is a product record with `options`, and its *variants* are the purchasable combinations of those options. When an agent reads a family's details, it receives every variant inside one fenced result. That result is limited by `max_fenced_chars`, which defaults to 12,000 characters. These steps keep a catalog within the limit.

1. **Keep shared content on the family.** Title, description and image describe the family as a whole. Override an inherited field on a variant only where it differs, for example a color that has its own image.

2. **Serve variants as compact rows.** Each row carries the variant's id, option values, price and stock, plus only the fields that differ from the family. Such a row runs 70 to 120 characters, which lets one family hold up to about sixty variants under the default cap.

3. **Count the variants in your largest family.** Exceeding the cap raises no error: the result is simply cut short. Check the biggest family against `max_fenced_chars` yourself.

4. **Split anything larger by its leading option.** A shoe sold in eight colors and fourteen sizes has 112 combinations, well over the sixty or so that fit. Serve it as one family per leading option, which gives eight families, one per color, each with fourteen size variants.

| Layout for the shoe | Families | Variants per family |
|---|---|---|
| One matrix | 1 | 112 |
| One family per color | 8 | 14 |